A telescope club's image-stacking agent answers "done" whenever Claude asks for a fresh shell, but it leaves the old process running with all of its stale variables. That shortcut breaks what the bash tool on the Claude API (`bash_20250124`) expects from the application.

Claude requests a restart with this tool input:

```json
{"restart": true}
```

The application then does three things. It kills the shell process, starts a new one, and returns a `tool_result` block that confirms the restart.

A restarted session starts clean. The previous working directory is gone, so are the environment variables, and so are any processes that were running in the old session. For the club's agent, a stacking job launched from the old shell ends with it, and an exported path to the raw frames has to be set again before later commands can use it.